Helena manages Claude Code for a university research group. She added the gateway address to the settings her organization delivers from the server, yet lab workstations that carry an MDM policy still refuse gateway sessions.

Where the `allowedProviders` list is set (Claude Code v2.1.285 or later) decides which `env` blocks count as pins. A pin is the endpoint variable's value in a managed `env` block that a session must match.

- When an administrator source on the machine, such as an MDM policy or a managed settings file, sets a list, only the `env` blocks of the machine's own administrator sources count.
- When only server-managed settings set a list, an `env` value in those server-managed settings counts too.

The workstations' MDM policy sets a list, so Helena's server-delivered value isn't a pin there. She puts the address in an `env` block of the machine's own administrator sources.